The data handling status of Claude Managed Agents (beta) has two parts. It is not eligible for HIPAA, and it is not eligible for Zero Data Retention (ZDR) apart from self-hosted Managed Agents under Legacy ZDR. Three endpoints are listed as applicable:

- `/v1/agents`
- `/v1/sessions`
- `/v1/environments`

Their names match three core concepts of the product: the agent definition, the running session and the environment where sessions run.